**`cases[].arms.with[].aborted`**

`cases[].arms.with[].aborted` appears in the JSON result of Claude Code's `claude plugin eval` when a mock, which answers MCP tool calls during an eval, stopped a with-plugin run. The stop can come through `expect:`, `abort_when` or the agent-mock call budget. The field carries `server`, `tool` and `reason`. A run stopped this way scores 0, and its `error` field stays `null`.